Checking entered data against original records is only one part of a trial monitor's job. The monitor also confirms that serious adverse events reached the sponsor and the institutional review board (IRB) within required timeframes, verifies drug/device accountability records, spots protocol deviations and reviews data quality. Consent and eligibility are verified for a sample of participants. Regulatory paperwork is reviewed too: IRB approval, informed consent forms, the principal investigator's CV, training documentation and the delegation log. These are the monitoring activities listed in Anthropic's clinical-trial-protocol skill (`anthropics/life-sciences`).